A hospital facilities coordinator has collected maintenance instructions from six people, and no two follow the same layout. He wants one predictable order so staff know where to look. The `/runbook` skill in Anthropic's Operations plugin supplies one. Its output is a Markdown document, and the sections of its template come in this sequence:

1. Purpose
2. Prerequisites
3. Procedure
4. Verification
5. Troubleshooting
6. Rollback
7. Escalation
8. History

The order moves from what the task accomplishes and what it needs, through the steps and the check that they worked, to fixing problems, undoing the work, contacting someone, and finally the record of past runs. A runbook, in this skill, is a step-by-step procedure for a recurring task. He can run `/runbook` for each maintenance job, and every document that follows the template will share these eight headings.